**Access review: what one Console Admin API key exposes**

Suppose a finance tool asks for a Console Admin API key so that it can chart token spending. Before handing one over, consider that this key has no scopes to choose. It manages the Claude Console organization in which it was created, and the tool would be able to call every API below.

| API | What the holder can do |
| --- | --- |
| Admin API | Manage members, invites, workspaces, and Developer API keys (the keys that call Claude) |
| Usage and Cost Analytics API | Report token usage and cost |
| Usage and Cost API (legacy) | Report usage and cost |
| Rate Limits API | Read the organization's rate limits and set workspace limits |
| Claude Code Analytics API | Report on Claude Code productivity |
| Compliance API Activity Feed | Read organization-wide activity events, provided the Compliance API was enabled before the key was created |
| Safety Cases API | Read and respond to Safety Cases, provided that API was available when the key was created |

The key can also read the organization's IP allowlist, through Admin API endpoints that are in beta.

Two qualifications matter for the review. Safety Cases access is mandatory for a key created while that API is available: it can't be left out, which is a reason to limit who may create and hold a key. In the other direction, sensitive actions such as inviting members are by default reserved for a token with the `org:admin` scope.

The finance tool needs only usage and cost reporting, yet the key also lets it change workspace limits.